**We're reorganizing the layout of our agent's memory store. Is there a move endpoint?**

Moving has no endpoint of its own, because it is a normal update. In Claude Managed Agents, UpdateMemory renames or moves a memory (one text document in a memory store) when you address it by its `mem_...` ID and send a new `path`:

```
POST /v1/memory_stores/{memory_store_id}/memories/{memory_id}
anthropic-beta: agent-memory-2026-07-22

{"path": "<new path>"}
```

The same request accepts `content`. Send `path` to relocate the document, `content` to rewrite it, or both to do the two at once. The URL takes the memory's ID and not its current path, so collect the IDs before you start. The API is in beta, and an archived store can't be written to.